**Foundry, "Hosted on Azure": does inference run inside our tenant?**

It does not. A Claude deployment in Microsoft Foundry that uses the Hosted on Azure option runs inference in a service that Anthropic operates on Azure infrastructure, outside your Azure tenant. The other option, Hosted on Anthropic, sends prompts and completions to Anthropic's own infrastructure for inference. The difference between the two is therefore which infrastructure does the work, Azure's or Anthropic's; neither places the model in your tenant. This applies when Claude Desktop on third-party (3P), the deployment mode that routes inference through your configured provider, is connected to Microsoft Foundry.